`system`, `name`, `description` and `metadata` are body fields of Create Agent (`POST /v1/agents`) in the Claude API's Managed Agents beta. The `system` field is a string containing the agent's system prompt. The `name` and `description` fields label the agent, and `metadata` holds key-value pairs. This excerpt from a request body shows the last three:

```json
"name": "My First Agent",
"description": "A general-purpose starter agent.",
"metadata": {
  "foo": "bar"
}
```